A writing assistant for novelists falls back from Claude Fable 5.1 to Claude Opus 5 when the primary is unavailable. The developer would rather see the request refused than have the fallback continue without the plot reasoning built up so far, and he goes looking for a strict option to turn on.

The Claude API offers none for this case. On replay, each `thinking` block goes through a model check, which asks whether the current model reads blocks from the one that produced them. That check has no error setting. A block the current model cannot read is dropped, not rejected, and as of 2026-09-03 the request returns 200. Claude Opus 5 cannot read Claude Fable 5.1's blocks, so they are left out of that call. A refusal has to come from his own routing code, by declining to send the conversation to an incompatible model.